How far back to read a client's email depends on the kind of review being prepared: roughly 3-4 months of messages for a quarterly meeting, around 12 months for an annual one, and a suitable period for an ad hoc one. Claude applies this rule when it searches a mailbox such as Gmail or Outlook for messages exchanged with the household's address. The instruction comes from `/pre-meeting`, the meeting-prep skill in Anthropic's Claude for Financial Advisors plugin.